After a fundraising fair, the coordinator of an animal shelter has a batch of new supporters who asked for updates. She wants to group them together for future mailings, and she is checking whether the email app she uses with Claude deals with recipients as well as with writing.

The Constant Contact app for Claude includes three list and contact tools:

```
createList
putList
bulkImportContactsJSON
```

Two of them, createList and putList, have names that refer to lists. The third, bulkImportContactsJSON, is named for importing contacts in bulk, with JSON, a structured text format, in its name. These three appear among the 14 tools on the Constant Contact listing in the Claude marketplace, next to the tools for email campaigns, previews and addresses.